**Checking marketplace content before connecting it**

Before connecting a Git repository as a plugin marketplace in Claude Enterprise, you can preview the outcome of a synchronization with nothing being connected or saved. Which Plugins API endpoint to use depends on where the content lives. Content in a public GitHub repository can be read directly, using `POST /v1/organizations/plugin_marketplaces/validate_repository`. For a private repository, or one on another host, zip the marketplace directory and upload the `.zip` file to `POST /v1/organizations/plugin_marketplaces/validate_archive`.